`rivet-javascript` is the official Zoom repository for Rivet, an API library that combines auth, webhooks and API access. A companion repository, `rivet-javascript-sample`, is a standup bot sample built with Rivet. The Zoom plugin in Anthropic's knowledge-work-plugins repository places both in the REST API group of its list of official Zoom samples, with 13 stars recorded for the library and 3 for the bot sample.